# Design note: an inventory table for Managed Agents vault credentials

Our provisioning service creates credentials in Claude Managed Agents vaults (beta, Claude API) and saves one row per credential from the returned object. This note fixes which columns the response can fill.

**Columns for every credential.** Alongside `type`, `id` and `auth`, the object supplies `vault_id` for the owning vault, plus `created_at` and `updated_at` in RFC 3339. `metadata` is a map of arbitrary string keys to string values, which we store as JSON. The `display_name` column is nullable because that field is optional and may be null. We derive an "archived" flag from `archived_at`: a timestamp is the moment of archiving, and null means the credential isn't archived.

**OAuth refresh columns.** An `mcp_oauth` credential that supports token refresh carries `auth.refresh`. From it we copy `client_id` and `token_endpoint`. Nullable columns take `resource` (the OAuth resource indicator) and `scope` (the scope for the refresh request), both optional. There is no refresh token column, since the response doesn't include one.

**Client authentication method.** `refresh.token_endpoint_auth` returns only a `type`, so one enum covers it: `none` when the token endpoint needs no client authentication, `client_secret_basic` for HTTP Basic, and `client_secret_post` for credentials in the POST body. The client secret stays out of the response and therefore out of the table.

**Injection columns.** For `environment_variable` credentials, whose secret replaces a placeholder in outbound requests, we map `auth.injection_location` to two booleans. `body` records substitution in the request body, and `header` records substitution in request header values.